Someone on a Mac can go on working while Claude operates apps, keeping control of the pointer and keyboard, and Claude generally holds off while that person types. If the full screen becomes necessary, a permission request comes before the first takeover in each session. This background-window behavior is the default for computer use when the Mac runs macOS version 15 or later. The feature is part of Claude Cowork and Claude Code in the Claude Desktop app, in beta on Pro, Max, and Ultra plans.